# Worked example: creating a Claude API user profile and reading the reply

This request to Create User Profile sends no user-profiles beta header, so the reply includes `programs`, the profile's standing in each Anthropic program. The `user-profiles-2026-09-04` and earlier beta headers would return `trust_grants` instead.

```bash
curl https://api.anthropic.com/v1/user_profiles \
    -H 'Content-Type: application/json' \
    -H 'anthropic-version: 2026-10-21' \
    -H "Authorization: Bearer $ANTHROPIC_API_KEY" \
    -d '{
          "external_user_details": {
            "account_status": "active",
            "country": "US",
            "entity_type": "business",
            "onboarded_at": "2024-11-02T08:15:00Z",
            "reference_id": "user_12345"
          },
          "metadata": {},
          "name": "Example User"
        }'
```

The returned `external_user_details` repeats those values. `US` is an ISO 3166-1 alpha-2 code, and `onboarded_at` is the platform-stated account-opening time in RFC 3339 (UTC). `business` is one of four entity types, next to `individual`, `non_profit` and `government`. The account status could also be `suspended` or `blocked`, and `user_12345` is the platform's own reference. `email_hash` and `name_hash`, hashes that the platform computes, come back `null` because neither was sent.

`name` carries the entity's real-world name and would be `null` if omitted. For a `passthrough` profile, which represents a company the platform resells Claude access to, it is the company's name. The empty `metadata` map has room for 16 pairs, with 64-character keys and 512-character values as the upper limits.

Suppose the reply contains this:

```json
"programs": {
  "cyber": {
    "requirements": null,
    "status": "active",
    "tiers": {
      "a": {"status": "inactive"},
      "b": {"status": "inactive"},
      "c": {"status": "inactive"}
    }
  },
  "efs": null
}
```

`cyber` is the Cyber Verification Program and `efs` is Enterprise Frontier Safeguards. An `active` status over three `inactive` tiers is consistent. The status turns `active` for one active tier or for the program's access to earlier models, which is not a tier. A profile with only that access looks like this, or shows `tiers` as `{}` on a response that does not report tiers.